A Safety Notice's `respond_by` field says only when Anthropic would like an answer to that notice, and it can be `null`. In Enterprise Frontier Safeguards (beta), the time allowed for responding to a Safety Case, Anthropic's request to investigate a set of messages, is 7 calendar days, counted from the case's `created_at`. The field never lengthens that window, whatever value it holds.

```json
"respond_by": "2026-11-30T18:42:07Z"
```